A site physician reviewing a draft protocol worries about patients who would still have unresolved side effects if the trial were stopped early, and about what becomes of the data already gathered.

In the clinical-trial-protocol skill from Anthropic's anthropics/life-sciences repository, early termination does not end care for safety. Enrolled participants continue safety follow-up per protocol or on an abbreviated schedule. Adverse events (AEs) are followed to resolution or stabilization, and participants are encouraged to complete a final safety visit.

The data work continues too. All data up to the termination point are collected, entry is completed for what is available, and a final database lock is performed. The available data are analyzed and a final study report is prepared and submitted to FDA and the IRB. Results are posted on ClinicalTrials.gov per 42 CFR Part 11, if applicable.